Moving a vault lookup between the direct Claude API, Claude Platform on AWS and Google Cloud (Anthropic managed) changes the URL and the authentication, while two headers stay identical in the example calls. A vault holds credentials for Claude Managed Agents sessions, and retrieving one is a beta operation. On all three platforms the examples send the version header `anthropic-version: 2026-10-21` and the beta header `anthropic-beta: managed-agents-2026-04-01`.